Learning that a Zoom cloud recording is ready, or that a new user has been added, is possible through two webhook events. The ready recording is announced by `recording.completed`. The added user is announced by `user.created`. The Zoom plugin for Claude, published in the anthropics/knowledge-work-plugins repository on GitHub, names these two alongside three meeting events in the common-events table of its `setup-zoom-webhooks` skill.